A logistics company is building a freight-quoting assistant on the Claude API, and its engineering lead wants to know whether anyone at Anthropic reads the conversations in the course of safety checks. The team runs the assistant in a workspace configured for Enterprise Frontier Safeguards (EFS), a beta offering that gives eligible organizations Zero Data Retention, with safety data written to storage the customer owns.

In that workspace, Anthropic Human Review is always off. Checking still happens: Anthropic's automated safety monitoring, a set of systems that look for patterns of misuse across many requests, examines the traffic. No person sees the content during that automated step. With EFS, the systems analyze data stored in the company's own cloud account, and the company's own team reviews any findings. The lead should therefore plan for staff at the logistics company to do that review.